**HTTP 301/302 redirects on Zoom download URLs**

HTTP 301 and 302 are redirect responses that a Zoom recording download URL may return. The API Architecture guide in the partner-built Zoom plugin tells clients to always follow them. With curl, the `-L` flag does this. In Node.js, `fetch` follows redirects by default, and the guide also sets the option explicitly:

```javascript
const response = await fetch(downloadUrl, {
  headers: { 'Authorization': `Bearer ${accessToken}` },
  redirect: 'follow'
});
```

Python's `requests` library likewise follows redirects by default, and the guide's call to `requests.get` passes `allow_redirects=True`.